**The `autoResize` option of the ext-apps `App`**

`autoResize: true` is an option of the `App` class in `@modelcontextprotocol/ext-apps`. It wires up a `ResizeObserver` that emits `ui/notifications/size-changed`, so the height of the iframe in which the host shows the MCP app widget tracks the rendered content. When the option is absent, the frame has a fixed height and tall renders get clipped. Anthropic's `build-mcp-app` skill advises setting it for any widget whose height depends on data.

```js
const app = new App(
  { name: "MyWidget", version: "1.0.0" },
  {},                       // capabilities
  { autoResize: true },     // options
);
```